`period` is a field of the Claude API's `IncreaseRequestApproveResponse` object, part of the spend limit Increase Requests resource. Its type is `SpendLimitPeriod`, which takes one of three string values: `"daily"`, `"weekly"` or `"monthly"`. Unlike several other fields on the same object, it is not declared as nullable.

```
period: SpendLimitPeriod
```